Chatbase says in its Claude marketplace listing that its AI agents do more than answer questions. They take ecommerce actions, with Shopify orders and Stripe refunds given as examples. They also handle lead generation and lead capture, and the leads they collect are sent on to a team's CRM (customer relationship management system) or to Zapier. Chatbase is an AI customer support platform and agent builder.